**Finding the setting for thumbs feedback in a Claude organization**

When the Primary Owner or an Owner of a Claude Team or Enterprise plan looks for the control over thumbs up / thumbs down feedback to Anthropic, the label to look for does not contain the word "feedback" or "thumbs". Members' ability to submit those ratings is governed by an organization setting labeled "Rate chats".